**Q: If I mark a folder `ro` in Claude Desktop's `allowedWorkspaceFolders`, is it guaranteed not to change on the SSH host?**

No. Setting `mode` to `ro` on an entry makes Claude Desktop 2.31226.0 or later give Claude Code on a Linux or macOS host permission rules that deny edits under that path. On earlier versions, the folder is allowed but not read-only. Even where they apply, the rules are only Claude Code's own checks on what Claude does in the SSH remote session. They don't restrict the SSH user or other programs that run under that account. Where a folder must not change, use the host's file permissions to keep the SSH user from writing to it.